Failures that wander are what make a lower Claude effort setting hard to judge during an eval-driven cost-reduction search. In measurements on representative benchmark evals, reduced effort did not break the same cases each time; the misses landed on different cases between runs, summed up as "shallower thinking fails wherever the margin is thin." Reading results case by case therefore cannot settle the question. The team repeats the eval several times and asks whether overall quality holds up, a standard called aggregate non-inferiority.